**Blanket rows in List RBAC Role Permissions output**

A blanket row is a permission entry whose `action` is `capability_access_all` or `capability_access_all_ga`. It stands for a group of product-feature entitlements: all of them except `inference_hooks_inspection` in the first case, and the stable-feature subset of those in the second. Code that enumerates a role's per-feature grants from the Claude API's List RBAC Role Permissions endpoint (role-based access control, Claude Enterprise organizations only) should treat a blanket row as granting every product-feature entitlement it covers. Otherwise it will under-report the role's effective access.

```bash
# Select blanket rows from a saved response
jq '.data[] | select(.action == "capability_access_all" or .action == "capability_access_all_ga")' response.json
```